Marcus, a freelance web developer, opens his laptop on a hotel network and gets no reply from Claude Code. Before he digs through his settings, he wants to know whether his machine can reach the API at all.

He can find out with one command:

```bash
claude doctor
```

Since Claude Code 2.1.331, `claude doctor` has an API connectivity section. It reports whether the API can be reached and gives the HTTP status or the error. When the connection wasn't tested, the section says why.

So Marcus reads that section first. It gives him either a result with an HTTP status or error to act on, or the reason no test took place.